Declaring an MCP (Model Context Protocol) server on a Claude Managed Agents (beta) agent takes only a name and a URL. In PHP SDK 1.0.0+ (earlier versions require a `type:` argument on most `::with()` calls), this argument of `$client->beta->agents->create` does it:

```php
mcpServers: [
    BetaManagedAgentsURLMCPServerParams::with(
        name: 'github',
        url: 'https://api.githubcopilot.com/mcp/',
    ),
],
```

No token appears there. The credential for that server URL is supplied later, at session creation. It lives in a vault, the store for MCP server credentials (Slack OAuth, GitHub MCP), and `$client->beta->sessions->create` attaches it through `vaultIDs: [$vault->id]`.